**Comparison: two workflows that pair a Claude skill with MCP**

Anthropic's December 2025 article on skills and Model Context Protocol (MCP) servers presents two real-world examples. Both rest on one division. MCP supplies connectivity, which is secure, standardized access to external systems such as GitHub, Salesforce, Notion or internal APIs. Skills supply expertise, the domain knowledge and workflow logic that decide, for instance, when to query a CRM, what to look for, how to format output and which edge cases need different handling.

| | Comparable company analysis | Meeting Intelligence |
|---|---|---|
| Origin | One of Anthropic's pre-built skills for common financial workflows | Notion's skill |
| MCP side | S&P Capital IQ, Daloopa and Morningstar, for live market data | A Notion connection that searches, reads and creates pages |
| Skill's first step | Identifies which data sources to query | Identifies relevant pages: projects, previous meetings, stakeholder info |
| Skill's middle step | Applies the methodology and formats the output | Structures an internal pre-read and an external agenda |
| Skill's last step | Validates against compliance requirements | Ensures outputs match formatting standards |

Comparable company analysis is a standard valuation method. Anthropic describes it as repetitive and error-prone, since analysts spend hours gathering metrics from multiple sources, applying the same methodology and formatting to compliance standards, and it considers the work well suited to skills and MCP together. Meeting Intelligence defines which pages to search, how outputs are structured and what sections they include.

The role of MCP differs between the two. In the finance workflow it appears in one step, pulling live financial data. In the Notion workflow it appears twice: it retrieves content, and later saves both documents to Notion, organized and linked.